**It's my own agent producing these files, so surely `f.filename` is fine as the save location?**

It isn't. The `filename` of an entry returned by `client.beta.files.list` for a Claude Managed Agents session is untrusted, so never write to a path taken from it. Create a folder per session and name each saved file after its `f.id`. Printing the filename in a log line still shows you which file is which. In TypeScript, where `f` is a downloadable entry of `files.data`:

```typescript
import fs from "fs";

const outDir = `session_files/${session.id}`;
fs.mkdirSync(outDir, { recursive: true });

const resp = await client.beta.files.download(f.id);
const outPath = `${outDir}/${f.id}`;
fs.writeFileSync(outPath, Buffer.from(await resp.arrayBuffer()));
console.log(`Saved ${f.filename} to ${outPath}`);
```